**Finding MCP servers beyond Claude**

Someone looking for servers that expose tools and data to AI applications is not limited to the Connectors offered in Claude. Outside of Claude there is an ecosystem of servers built on the Model Context Protocol (MCP), the open standard defining how LLMs communicate with external systems. Anthropic, writing on October 31, 2025, said this ecosystem is found on the open-source MCP Registry.